**Claude Sonnet 5.5 prompt cache read price**

Prompt cache reads on Claude Sonnet 5.5 cost $0.10 USD per million tokens as of October 7, 2026, down from $0.20 USD. Expressed against the model's base input price, the multiplier went from 0.1x to 0.05x. Cache writes and all other prices did not change. The figure is specific to Claude Sonnet 5.5: the price of a cache read differs by model, so no single number holds across all Claude models.